**Shape of a `user.tool_confirmation` in Python**

A `user.tool_confirmation` event has two fields besides its `type`: `tool_use_id`, set to the `id` of the paused tool event, and `result`, which is `"allow"` or `"deny"`. It goes to the Claude Managed Agents session through `client.beta.sessions.events.send`.

```python
client.beta.sessions.events.send(
    session_id=session.id,
    events=[{
        "type": "user.tool_confirmation",
        "tool_use_id": event.id,
        "result": "allow" if approve(event) else "deny",
    }],
)
```

`approve()` is not part of the SDK. The developer writes it, either to ask a person or to apply a rule, and it should deny when the run is unattended.